**Worked example: inspecting the packages of a cloud environment**

An engineer wants to see which Python packages an Anthropic Cloud environment installs, and whether a limited network policy permits access to public registries. The `anthropic_beta_environment` data source in the Anthropic Terraform provider (public beta) reports both.

```hcl
variable "environment_id" {
  type = string
}

data "anthropic_beta_environment" "build" {
  environment_id = var.environment_id
}

output "python_packages" {
  value = data.anthropic_beta_environment.build.config.cloud.packages.pip
}

output "registries_allowed" {
  value = data.anthropic_beta_environment.build.config.cloud.networking.limited.allow_package_managers
}
```

The data block omits `betas`. That optional list only adds values to the `anthropic-beta` header, on top of the provider's `betas` and `managed-agents-2026-04-01`, which is always sent.

Both outputs pass through `config.cloud`, because `config` is either Anthropic Cloud or self-hosted. The self-hosted branch, `config.self_hosted`, lists no attributes, so these paths apply to cloud environments.

The first output reads `pip`, the list of Python packages to install. It is one of six List of String attributes in `config.cloud.packages`. The others are `apt` for Ubuntu/Debian, `cargo` for Rust, `gem` for Ruby, `go` for Go and `npm` for Node.js. A `type` string sits beside them, and its only available value is "packages".

The second output assumes a limited policy. Its Boolean permits outbound access to public package registries (PyPI, npm, etc.) beyond those listed in `allowed_hosts`, the list of domains the container can reach. A sibling Boolean, `allow_mcp_servers`, does the same for MCP server endpoints configured on the agent.